# How to pin a calendar server's tools and block a destructive one (Python)

With the MCP connector (beta) in the Claude Messages API, a beta header that supports pinning, `mcp-client-2026-09-15` or `mcp-client-2026-11-21`, gives two ways to stop the API from asking a server for its tools again. You can return the assistant message holding the `mcp_tool_listing` block unchanged under the same header, or you can copy that block's `tools` into the server's `mcp_toolset`. This guide takes the second way. Replace the URL and token with your server's.

```python
import anthropic
from anthropic.types.beta import (
    BetaMessageParam,
    BetaRequestMCPServerURLDefinitionParam,
)

client = anthropic.Anthropic()
servers: list[BetaRequestMCPServerURLDefinitionParam] = [{
    "type": "url",
    "url": "https://example-server.modelcontextprotocol.io/sse",
    "name": "google-calendar-mcp",
    "authorization_token": "YOUR_TOKEN",
}]
messages: list[BetaMessageParam] = [
    {"role": "user", "content": "What is on my calendar?"},
]

def ask(toolset):
    return client.beta.messages.create(
        model="claude-opus-5-6",
        max_tokens=1024,
        betas=["mcp-client-2026-09-15"],
        mcp_servers=servers,
        tools=[toolset],
        messages=messages,
    )

toolset = {
    "type": "mcp_toolset",
    "mcp_server_name": "google-calendar-mcp",
    "configs": {"delete_all_events": {"enabled": False}},
}
first = ask(toolset)
listing = next(b for b in first.content if b.type == "mcp_tool_listing")

second = ask({**toolset, "tools": [
    {"name": t.name, "description": t.description, "input_schema": t.input_schema}
    for t in listing.tools
]})
```

1. The first request is unpinned, so the API asks the server and the response includes a listing.
2. Each pinned entry takes three fields: `name`, `description` and `input_schema`. Keep `name` as the server lists it, with no server name attached.
3. In the second request, the toolset's tools are exactly the copied entries. Both `default_config` and `configs` still apply to them, so `delete_all_events` remains disabled.
4. The API does not ask this server for its tools on the second request, so `second` contains no `mcp_tool_listing` block.